**Certificate check before deploying a corrected MCP tunnel value**

The certificate check is the first step in deploying a corrected domain or ID on a Claude Enterprise MCP tunnel that uses your own server certificate. Check the certificate against the correct domain. On Docker Compose, also print the names in each host's certificate from the deployment directory and compare them with that domain:

```bash
sudo openssl x509 -in data/tls.crt -noout -ext subjectAltName
```

A failed check means renewing the server certificate for the correct domain. Research preview tunnels qualify for these steps only on release 3.0.0 or later.